A school business manager is drafting a note for the governors and needs numbers, not impressions: if staff adopt an AI marking platform, how much time has it been reported to give back?

Anthropic's case study of Dolly, a company whose Claude-powered platform serves UK teachers, gives two figures that fit the question. Marking time for digital quizzes and assessments fell by 60-70%. Each teacher saved 8-10 hours per week, counted across multiple classes.

The manager should carry the conditions into the note. The 60-70% reduction is stated for digital quizzes and assessments specifically, and the 8-10 hours is a weekly total per teacher over several classes. Both results are reported in Anthropic's Dolly case study, where the platform uses Claude through Amazon Bedrock.